**Q: Shouldn't every verification failure in my MCP server just be a 401? The TypeScript example rethrows some errors and I don't see why.**

Some failures are outages rather than bad tokens. `requireBearerAuth` in the Model Context Protocol (MCP) TypeScript SDK answers 401 when your verifier throws an `OAuthError` with the code `OAuthErrorCode.InvalidToken`, and 500 for any other exception. Three `jose` error codes mean the signing keys could not be fetched, so the example rethrows them:

```typescript
const JWKS_OUTAGE = ["ERR_JWKS_TIMEOUT", "ERR_JWKS_INVALID", "ERR_JOSE_GENERIC"];

// in the catch block of verifyAccessToken
if (error instanceof errors.JOSEError && !JWKS_OUTAGE.includes(error.code)) {
  throw new OAuthError(OAuthErrorCode.InvalidToken, "Invalid access token");
}
console.error("Could not verify the token:", error);
throw error;
```

`errors` is imported from `jose`, while `OAuthError` and `OAuthErrorCode` come from `@modelcontextprotocol/server`.